During live matches, a sports app posts one-line captions, and its developer wants them cheap. Suspecting that reasoning can be shut off if the model is also told to work lightly, the developer pairs `thinking: {"type": "disabled"}` with `low` effort on Claude Opus 5.5. The Messages API answers with a 400 error.

No pairing works. Adaptive thinking on Claude Opus 5.5 is always on and cannot be turned off, and `thinking: {"type": "disabled"}` returns a 400 error at every effort level. Effort is the primary control for how much this model reasons and what a request costs, so the developer removes the disabling setting and tests effort levels alone, here with the Python SDK:

```python
client = anthropic.Anthropic()

response = client.messages.create(
    model="claude-opus-5-5",
    max_tokens=4096,
    messages=[{"role": "user", "content": "Caption this play: ..."}],
    output_config={"effort": "low"},
)
```